`createSdkMcpServer().instance` holds an MCP SDK v1 server, and version 0.3.340 of the Claude Agent SDK for TypeScript deprecated it. In the release that moves the peer dependency to MCP SDK v2 (`@modelcontextprotocol/server` `^2.3.0`), the instance becomes a v2 server with a new type. The arguments of `tool()` do not change, and neither do those of this call:

```ts
createSdkMcpServer({ name, tools })
```